A graduate student in security management wants to hear how someone responsible for a very large consumer platform thinks about keeping watch over AI agents. One place to start is the interview that Anthropic published on October 13, 2026, in its Perspectives category, titled "Uber's CISO on building an insider threat program for AI." The subject is Philip Martin, Uber's Chief Information Security Officer (CISO). He leads the team that protects Uber's data and the riders, drivers and couriers who use the platform, a real-time marketplace with over 40 million trips and delivery orders a day. The conversation covers the importance of monitoring and observability for AI agents, and how Uber's open-source tooling works alongside Anthropic's Enterprise Frontier Safeguards. It is listed as a 7-minute read.